The maintainer of an essay feedback tool wants to compare today's Claude models with the generation before them, using the same set of student essays. He guesses at the older names by subtracting a version number, but he isn't sure the pattern holds across families.

The Claude API has a previous model in each of three families, each with an exact ID for the `model` field:

| Role | Model | ID |
| --- | --- | --- |
| Previous Opus model | Claude Opus 5.5 | `claude-opus-5-5` |
| Previous Sonnet model | Claude Sonnet 5.5 | `claude-sonnet-5-5` |
| Previous Haiku model | Claude Haiku 4.5 | `claude-haiku-4-5-20251001` |

His guess would have gone wrong on Haiku. Claude Haiku 5.5 is the current Haiku model, and the one before it is Claude Haiku 4.5, whose ID ends in a date. The Opus and Sonnet predecessors are both version 5.5, one step behind Claude Opus 5.6 and Claude Sonnet 5.6.